A request to create a Claude Managed Agents session with async tools can come back as a 400 whose message includes either `does not support async tools` or `is not available for this session`. The causes differ: the first is about an unsupported model, and the second is about whether Anthropic offers async tools for the session. Both errors in the Managed Agents beta (header `managed-agents-2026-04-01`) share one error code, `async_tools_unsupported`.